A people operations coordinator at a retail chain brings on seasonal staff in large batches and sees them leave a few months later. Each arrival and departure is handled a little differently depending on who is on shift, and she wants the steps to be consistent and open to review afterward.

Serval, a Claude-powered service management platform listed on Claude Marketplace, offers to automate access and the employee lifecycle. Its listing says teams can run just-in-time access, onboarding, and offboarding "through deterministic, auditable workflows." The two adjectives match her two concerns: deterministic speaks to predictable steps, and auditable speaks to being able to check them. In Serval, an admin describes an automation in plain language, the AI agent Catalyst drafts a code-based workflow, and the admin reviews and publishes it.